**Q: I've debugged enough integrations to know you find the broken layer before guessing at fixes. Does the Zoom plugin's `/debug-zoom` workflow start that way?**

Yes. Step one of the `/debug-zoom` workflow, in the partner-built Zoom plugin for Claude, tells Claude to identify which layer of the Zoom integration is failing. The skill names six candidates: auth, API request, webhook, SDK init (initializing a Zoom SDK), media/session behavior, and MCP transport (the connection to a Model Context Protocol server). Only after that step does the workflow move on to asking for missing evidence and ranking possible causes. This order matches the skill's stated purpose of isolating the failure point, and "most likely failure layer" is also the first item in the output it specifies.